**Beginner question: I wrote a skill for Claude Code and don't want it anymore. Is there an uninstall command?**

For a skill you made yourself, you delete its folder. The path depends on whether it's a personal skill or a project skill:

- Personal: `~/.claude/skills/<skill-name>/`
- Project: `.claude/skills/<skill-name>/`

Once the directory is gone, Claude Code drops the skill from the `/skills` menu in your current session. Content that Claude Code had already loaded from the skill is a separate matter: it follows the skill content lifecycle, under which a loaded skill's content stays in context across turns.